**Two ways to get a token for listing service accounts**

Before calling `GET /v1/organizations/service_accounts` on the Claude API to list an organization's service accounts, a caller needs an OAuth access token scoped to `org:admin`; an Admin API key is not accepted. There are two routes to such a token. One is a workload identity federation rule, where workload identity federation is abbreviated WIF. The other is logging in from the command line with the scope named explicitly:

```bash
ant auth login --scope org:admin
```